**I've dug through Slack's preferences looking for where to hook my tools up to Claude for direct messages. What am I missing?**

Slack is the wrong place to look, because it has no connector settings of its own. With Claude Tag, a one-to-one DM with Claude runs on your own claude.ai account, so the connectors that apply there are the personal ones you added to that account.

You can review them at `claude.ai/customize/connectors/yours`. Add a connector to your account on claude.ai, and it applies in your one-to-one Slack DMs with Claude.